The floor schematic of the `daily-production-report` skill (Claude for Manufacturing plugin) reads its colour thresholds from the plant profile's `OEE thresholds` line, written as "good at or above X%, poor below Y%". OEE is overall equipment effectiveness. The legend always prints the active cutoffs. When the line is missing or a placeholder, the defaults apply and the legend prints once: "Colours use default thresholds (75% / 60%), not confirmed for this plant." A report run cannot change a threshold; that takes the profile's two-turn approval via the `onboarding` skill.